Output parameters for a fallback attempt on a Claude API `/v1/messages` request come from two places, the request and the fallback entry, and the two are combined field by field. A caller who wants to supply such parameters for one substitute model does so inside that model's entry in the `fallbacks` chain. The place for them is the entry's optional `output_config` field, which accepts a `BetaOutputConfig` object or null.